One `tool_result` per call is the rule for applications that handle the Claude API's browser toolset (`browser_toolset_20260801`) themselves. Claude often asks for several browser actions in a single turn, each as its own `tool_use` block. The application executes them in order and sends all the results in the next `user` message, each echoing `"toolset_name": "browser"`. If any call goes unanswered, the next request is rejected.